Before each release, Diego pastes a long changelog-drafting prompt into Claude Code from a notes app. He does it in his game engine repo, his website repo, and two side projects.

A personal skill removes the pasting. A skill is a folder with a `SKILL.md` file plus any supporting files, and skills in `~/.claude/skills/` are available in all of Diego's projects on this machine. Saved as `~/.claude/skills/changelog/SKILL.md`, his prompt runs as `/changelog`, or when Claude matches a task to the skill.

Single-file commands in `~/.claude/commands/` have the same reach and are invoked with `/command-name` or when Claude matches the task to a command. Both folders use the same format as their project versions, `.claude/skills/` and `.claude/commands/`. For something new, a skill is the one to choose, because it can bundle reference docs, templates, or scripts alongside the prompt.